Claude Tag, which is Claude working in a Slack workspace, can't read an image or PDF that exceeds its size limit. The limit is about 3.75 MB for each image and 5 MB for each PDF. When an attachment is over, Claude answers from the rest of your message. To give it a larger file, resize the image, split the PDF, or paste the text into the message.